**When `docker run --rm` throws away my per-session sandbox, where do the agent's memory files go? Do I need to persist them on the host? (Claude Managed Agents, self-hosted)**

They go to the memory store on Anthropic's side, so host persistence isn't needed. The SDK's `EnvironmentWorker` uploads the agent's changes before the sandbox exits, and a discarded container leaves no directories behind to clean up. You can skip bind-mounting the memory directories.

The one thing the image must provide is a writable `/mnt/memory`. The worker creates each store's directory under that path when the session starts, so don't create those subdirectories yourself. For an early stop, use a signal that the entrypoint turns into cancellation, because a kill prevents the upload from running.